**Bounding how long a Claude Code request waits out capacity errors**

With the retry watchdog on (`CLAUDE_CODE_RETRY_WATCHDOG`), an API request that keeps meeting `429` or `529` capacity errors has no time limit on its wait by default. From Claude Code v2.1.295, you can put a per-request ceiling on that wait, expressed in milliseconds, through `CLAUDE_CODE_RETRY_WATCHDOG_MAX_WAIT_MS`. This example allows each request 30 minutes:

```bash
export CLAUDE_CODE_RETRY_WATCHDOG=1
export CLAUDE_CODE_RETRY_WATCHDOG_MAX_WAIT_MS=1800000
```